**Q: We're starting a new project on the Claude API. There are a lot of models listed. Does it matter whether we pick an older one?**

Older Claude models might still be available, but Anthropic advises defaulting to the latest models where possible. There are four of them, priced per MTok (million tokens):

- Claude Fable 5.2: $8 input, $40 output
- Claude Opus 5.6: $4 input, $20 output
- Claude Sonnet 5.6: $2 input, $10 output
- Claude Haiku 5.5: from $0.10 input, from $0.50 output

Capacity won't decide between them. Each of the four has a context window of 1M tokens and a max output of 128K tokens. A fresh project has no migration to worry about, so choose among these.